The forecast template of the `exam-forecast` skill, in the law-student plugin of Anthropic's claude-for-legal repository, contains a table headed "Subject weighting (historical)". Each row is a topic, followed by its average weight on past exams, whether the current syllabus includes it, and a forecast weight:

```markdown
| Topic | Past exam weight (avg) | In current syllabus? | Forecast weight |
|---|---|---|---|
| [topic 1] | [%] | [yes/partial/no] | [heavier / stable / lighter] |
```